**Launch checklist: IAM and CloudTrail for a Claude Managed Agents project on AWS**

This checklist suits a team about to ship a project on Claude Platform on AWS that uses Claude Managed Agents along with files and skills.

**Know the two CloudTrail classes.** AWS CloudTrail labels every Claude Platform on AWS action as either a Data event or a Management event. Data events are high-volume operations on the data plane, and Management events are operations on the control plane. The project's file and skill calls are Data events, as are inference, batch, model, user profile, and usage and cost actions.

**Expect Managed Agents activity in both classes.** Vault actions and webhook actions are Management events. Vaults hold credentials and webhooks hold signing secrets, so these actions benefit from default-on audit logging. Every remaining Claude Managed Agents action is a Data event.

**Leave beta out of the policy.** If the code sends the `anthropic-beta` header, no additional IAM action is involved. The action mapped to a route, such as `CreateFile` for `POST /v1/files`, authorizes the beta variant of that route too.

**Name who can ask for more capacity.** On the Claude Console **Rate limits** page, looking at the limits is not subject to IAM action checks, but asking for an increase is. The person needs `aws-external-anthropic:ListAccountRateLimitIncreaseRequests` for the **Request higher limits** button to be visible and `aws-external-anthropic:CreateAccountRateLimitIncreaseRequest` to submit the request, each with `Resource: "*"`. The button additionally requires the Claude Console Admin role, so the Developer role is not enough even with both actions granted.